iQuota Hotels is a plugin listed in the Claude marketplace and made by iQuota. It lets a traveller search live availability for places to stay and then book one directly with the property. The kinds of accommodation it covers are independent hotels, apartments and villas. Both the search and the booking run through the iQuota MCP server. On payment, the plugin's listing states: "The traveller pays the property."